The **Custom roles** access level is what a Claude Tag channel manager needs for the role to work (Enterprise plan). Adding a member who is on the User or Claude Code user level moves them to **Custom roles** in the same step, with a confirmation first if they already hold other custom roles. Members on any other level show **Not in effect** until their level is changed on the Members page. The move doesn't happen when an identity provider manages access levels, and a Claude Tag admin needs **User Management** set to **Can manage** for it.